Scheduled runs of a Claude Managed Agents deployment may start slightly later than their cron time, because every fire carries a small jitter specific to the schedule. The listed times are therefore the earliest start, with the real start at or shortly after them. In the beta deployments API, at most 5 such times are returned. A paused deployment still lists them, showing what would happen if it were unpaused, while an archived deployment (one with `archived_at` set) lists none. They appear in `schedule.upcoming_runs_at`.